A message thread on the Claude API caches nothing. It lets later calls send only their new messages, but the model still reads the whole conversation on each call. Prompt caching is the feature that spares the model from reprocessing the prompt's prefix. The two address different parts of the wait, so a thread complements caching and does not replace it, and its latency effect should be measured on top of caching.